Dust is a European software startup and a Claude Platform customer. Its product is a multiplayer AI platform for human-agent collaboration, meaning a shared workspace in which a company's teams build, deploy and manage AI agents. Those agents are model-agnostic and are connected to the company's knowledge, tools and workflows. A Dust agent both reads from the company's stack and writes back to it, for instance by updating the CRM, drafting a report or kicking off a workflow, and none of this requires writing code.